A podcast hosting service tags episode transcripts once a week in one large job of 2,000 requests. Just after submitting it, the developer notices that a single request was copied from the live chat code, still marked for a customer to pay. Her first thought is that the whole job is spoiled and must be sent again.

That isn't necessary. The job uses Message Batches on the Claude API, and the stray marking comes from Linked billing, a beta feature that bills a request to a customer's own Claude organization. Batches can't bill customers, so that one request is refused, with an `errored` result and an `invalid_request_error`. The refusal is confined to it: the batch's other requests run as usual.

She only needs to resend the refused request, this time with `bill_to` set to `self` or with no `billing_policy` field.